The first version of proof.md in a math-proof siege run comes from a single judge sub-agent, and the skill covers two ways this can go off the usual path. A missing file earns one more launch, with a paragraph telling the judge to write it now; a second miss makes the run stop and report. A run in which no wave ever ran (R = 0) has no final-round results, so the brief instead says "(no wave completed before the rounds ended — work from the summary and ledger)". This is step (e), draft, in `/math-proof:siege`, performed by `math-proof-judge` with the DRAFT BRIEF.